Administrators who set `deploymentDisplayName`, `deploymentDisplaySubtitle`, `endUserAttribution` or `userContentRendererUrl` as flat MDM keys had nothing to rename for Claude Desktop v1.25927.0 (2026-08-04). The layout did change for third-party (3P) deployments that deliver them in nested form: the two display keys went beneath `appearance`, and the other two went beneath `workspace`. This relocation was marked as breaking and applied to the nested v2 bootstrap response.